A puzzle publisher wants a themed crossword booklet checked against a list of criteria. The developer's first draft passes the goal and the criteria as arguments when creating the session, beside the agent and environment IDs.

Claude Managed Agents (beta) doesn't take them there. `outcome`, `rubric` and `description` do not belong on `sessions.create()`, because an outcome (a graded goal) is always sent as a `user.define_outcome` event. In Python, with `RUBRIC` standing for the grading criteria:

```python
session = client.beta.sessions.create(
    agent=AGENT_ID,
    environment_id=ENVIRONMENT_ID,
)

client.beta.sessions.events.send(
    session_id=session.id,
    events=[{
        "type": "user.define_outcome",
        "description": "Build a crossword booklet on astronomy",
        "rubric": RUBRIC,
    }],
)
```

Work begins on receipt, so no `user.message` is needed to kick it off. For a single round trip, one such event can go in the session's `initial_events` array; it is still an event, and omitting its `rubric` there rejects the create with a 400.